`message.usage`, in the Anthropic Python SDK, is the response property to read once `client.messages.create()` has returned. It gives the exact token usage of that particular request, split into an `input_tokens` figure and an `output_tokens` figure. Printing the property displays a `Usage` value like the one in the comment below, where the numbers are only an example.

```python
from anthropic import Anthropic

client = Anthropic()

message = client.messages.create(
    max_tokens=1024,
    messages=[{"role": "user", "content": "Name three rivers."}],
    model="claude-opus-5-6",
)
print(message.usage)
# for example, Usage(input_tokens=25, output_tokens=13)
```